**Q: I run Claude Desktop on third-party (3P) on Linux and signed in to a plugin's server. Where is that sign-in saved?**

On Linux, and on Windows too, sign-ins to plugin servers that you make outside **Code** are saved in a `.credentials.json` file. Check two places in the application-data directory: `plugin-mcp-auth/` and `connectors/*/plugin-mcp/`. For you the directory is `~/.config/Claude-3p/`, and on Windows it is normally `%LOCALAPPDATA%\Claude-3p\`.

On those two platforms, the app doesn't encrypt sign-ins to plugin servers. Other standard OS accounts on the machine can't read files in the application-data directory, but administrators can, and protection at rest depends on the device's full-disk encryption.